# Adapting the MCP Agent Template to Your Own Server

Start from this working definition of a Claude Managed Agents agent, written for the beta TypeScript SDK, and edit it in three passes.

```typescript
const agent = await client.beta.agents.create({
  name: "MCP Agent",
  model: "claude-opus-5-6",
  mcp_servers: [
    { type: "url", name: "my-tools", url: "https://my-mcp-server.example.com/sse" },
  ],
  tools: [
    {
      type: "agent_toolset_20260401",
      default_config: { enabled: true, permission_policy: { type: "auto" } },
      configs: [
        { name: "web_fetch", enabled: false },
        { name: "web_search", enabled: false },
      ],
    },
    { type: "mcp_toolset", mcp_server_name: "my-tools" },
  ],
});
```

**Pass 1: the address.** Replace the example `url` in `mcp_servers` with your server's URL. The `mcp_toolset` entry holds no URL, so it needs no edit in this pass.

**Pass 2: the name.** If you change `"my-tools"` to `"inventory"`, change it in two places: the `name` in `mcp_servers` and the `mcp_server_name` in `tools`. The toolset refers to its server by that name.

**Pass 3: the credentials.** Add nothing to the agent, because auth belongs in a vault. It arrives when a session is created:

```typescript
const session = await client.beta.sessions.create({
  agent: agent.id,
  environment_id: environment.id,
  async_tools: { type: "enabled" },
  vault_ids: [vault.id],
});
```

`vault_ids` is one of two optional session attachments. The other, `resources`, mounts uploaded files.

The template leaves `web_fetch` and `web_search` off. Enable them only when the job needs the web. Under the `auto` permission policy a tool call can pause for approval. Answer `deny` when nobody is watching the run, and never answer `allow` to every paused call.